A revenue operations analyst is handed sixty unfamiliar company domains from a partner's referral program. He asks two practical questions: does each domain need its own lookup, and how do the answers find their way back to the right line in his sheet?

Neither is left to chance in List Mode, the list-qualifying part of the Common Room plugin's prospect skill. Claude puts up to 25 domains into a single `ProspectorCompany` query, the object type for companies not yet in Common Room. The domains go in as an `or` group of `eq` clauses, each clause an exact match on `groupWebsite`. At that limit, his sixty domains fit in three queries. When results return, Claude matches each company back to its row in the list by `primaryWebsite`, a field the query requests.